Sign in with your work account only after confirming that two codes are the same: the one on the page that opened in your browser and the one in the chat panel of the Claude Code VS Code extension. Should they differ, close that browser page and report it to your administrator. This comparison finishes the sign-in to your organization's Claude apps gateway, which is available from the chat panel in Claude Code v2.1.316 or later once the gateway URL is set on your computer.